**User interaction in the MCP Skills extension**

The Model Context Protocol (MCP) Skills extension, `io.modelcontextprotocol/skills`, does not mandate a specific user interaction model. Each host application determines how skills, which are directories of workflow instructions built around a `SKILL.md` file, are exposed to the model and to the user. The model can select a skill based on its name and description, or the user can select one explicitly.